A teacher may ask for a new lesson without saying which grade, subject or topic it is for. Asking about those details right away is not the intended first move. Before any clarifying question about grade, subject, topic, standard or timing goes to the teacher, the lesson-building skill is supposed to be loaded already. That ordering is written into the description of `k12-lesson-plan-creation`, in Anthropic's anthropics/k12-teacher-skills repository.